A program manager at a small food pantry has a grant report due on Friday. In past years she copied numbers out of spreadsheets into the foundation's form by hand and later couldn't remember where half of them came from.

The `/grant-reporting` skill in Claude for Nonprofits, a plugin used in Claude Cowork, handles the first pass of this job. It produces a draft that follows the funder's own form and gives a source for every figure, so she can trace each number back to its document. Where her documents lack a figure or an explanation, Claude leaves a placeholder in brackets.

The draft is not the finished report. She still supplies the missing figures, writes the missing explanations, and submits the report to the foundation herself.